Injecting a specific API key into an Anthropic Go SDK client is the exception to the usual pattern, in which the client finds `ANTHROPIC_API_KEY`, `ANTHROPIC_AUTH_TOKEN` or an `ant auth login` profile by itself. When a Claude Managed Agents program must supply the key directly, it passes a client option to the constructor. That option is `option.WithAPIKey`, imported from `github.com/anthropics/anthropic-sdk-go/v2/option`, and it is meant only for this situation.

```go
client := anthropic.NewClient(option.WithAPIKey("your-api-key"))
```